Before writing any code, a museum's web developer needs to decide how to cut hundreds of exhibit documents into pieces that a search step can pull into prompts. She wants a short list of options to compare.

Cutting documents this way is called text chunking, a step in RAG (Retrieval Augmented Generation). The Claude Academy course "Claude with Amazon Bedrock" names three main strategies:

- **Size-based:** divide the text into strings of equal length.
- **Structure-based:** split on document structure such as headers, paragraphs or sections.
- **Semantic-based:** group related sentences or sections using NLP (natural language processing) techniques.

Each comes with a trade-off. Size-based chunking adds overlap to preserve context, structure-based chunking needs a known structure, and semantic-based chunking is costly but yields more relevant chunks. Her choice depends on her documents and use case.